**Q: Nobody on my team writes API code. We just use claude.ai at work under Claude Enterprise, and we'd like Claude to reach an MCP server on our internal network. Do we sign up for the research preview I heard about?**

The research preview applies to Claude Platform, which is for apps and agents built with the Messages API or Claude Managed Agents. Your team wants MCP tunnels on Claude Enterprise, where the feature is available for an organization's members who work in claude.ai. To get access, ask your Anthropic account team.

An MCP tunnel gives Claude a path to a Model Context Protocol (MCP) server inside your private network. Its connections start within that network, so your firewall needs no inbound rules.